A **Draining** Amazon S3 bucket, one that a workspace used earlier but none uses now, can be cut off from Anthropic's use for good in the Enterprise Frontier Safeguards (EFS) beta, with limits. On Claude Platform on AWS, the option disappears after a workspace has used the destination. On Claude Platform, Anthropic's records must show that the organization uses Claude only for internal tools. The irreversible action is deleting the storage destination.